On Windows, the wait between re-reads of registry policy grew from 30 minutes to 6 hours with release 0.3.328 of the Claude Agent SDK for TypeScript. The longer interval applies during the time when no policy is present in the registry. The function whose re-read schedule changed in this way is `resolveSettings()`.